Omar works on two projects in two terminal windows, and the MCP connections he opens for one keep showing up in the other. He would like one window to have a separate set.

That sharing is the default for `mcpdo`, the experimental client in the `@modelcontextprotocol/inspector` package: every shell uses one background daemon, so a connection opened in one terminal is usable in another. To give the current shell its own daemon and connections, he runs:

```bash
eval "$(mcpdo private)"
```

This exports `MCP_INSPECTOR_DAEMON_DIR`, the directory for the daemon's socket, lock, token and log, and `MCP_INSPECTOR_DAEMON_TOKEN`, the token presented to the daemon. The separation keeps connections apart, which is what Omar needs. It is not a security boundary against other processes running as the same user.